**How control over Zoom breakout rooms is divided on Windows**

One person in a meeting can hold more than one kind of breakout room permission at the same time, because the Zoom Windows Meeting SDK splits control across five separate roles. The Zoom plugin in Anthropic's knowledge-work-plugins repository pairs every role with the interface that represents it. `IBOCreator` stands for Creator, `IBOAdmin` for Admin, `IBOAttendee` for Attendee, `IBOAssistant` for Assistant and `IBOData` for Data.